**Q: If the connection to an SSE MCP server drops during a Claude Code session, it reconnects by itself, doesn't it?**

It does. Automatic reconnection on disconnect is the last of five stages that the plugin-dev mcp-integration reference lists for SSE (Server-Sent Events) servers, which are hosted Model Context Protocol (MCP) servers that stream over HTTP:

1. **Initialization:** An HTTP connection is established to the configured URL.
2. **Handshake:** The MCP protocol is negotiated.
3. **Streaming:** The server sends events via SSE.
4. **Requests:** The client sends HTTP POST requests for tool calls.
5. **Reconnection:** The connection is re-established automatically after a disconnect.

The same reference still lists handling connection failures gracefully among its SSE best practices.